Getting a more thorough response from Claude in Claude Enterprise costs more tokens, and tokens are how the organization's usage is counted. Not every task calls for that extra thoroughness, so the guidance for users is to fit the setting to the work they are doing. The setting that governs this balance between thoroughness and token consumption is the effort level, which users can see beside the name of the model.